Hundreds of hobbyists chat at once with an amateur-radio tutoring bot, all served by one Go process running Claude Fable 5.2 (`claude-fable-5-2`). The developer has registered middleware that hands declined requests to a backup model, and now wonders whether its bookkeeping should be one global variable or something narrower.

In the Claude Go SDK, the client-side refusal fallback middleware keeps its state per conversation. The state is supplied like this:

```go
betafallback.WithBetaFallbackState(&betafallback.BetaFallbackState{})
```

So each hobbyist's chat gets its own `BetaFallbackState`, rather than one shared by all.

The middleware comes from `lib/betafallback` and is registered with `option.WithMiddleware(betafallback.BetaRefusalFallbackMiddleware(...))`. It is the route for platforms other than the Claude API and Claude Models on Google Cloud (Anthropic managed). With a `bedrock.With...` or `vertex.With...` option, it must be passed to `anthropic.NewClient` before that option; otherwise, or on a single call, it silently does nothing.